AgentMail, the email connector in the Claude marketplace, describes itself in its listing as built for two-way conversations. The listing sets this against traditional email APIs, which it says were built for one-way notifications. In practice, according to AgentMail, an agent can read a thread that arrives in its inbox, understand what it says, and write a response that fits the context, in the way a person handling the same mail would.